A tutoring app's math helper had a typo in the system prompt it used two releases ago. The developer wants to open that older configuration, fix the word in place and carry on as though the mistake never happened.

In Claude Managed Agents, that edit isn't possible. An agent is the stored configuration (model, system prompt, tools, MCP servers, skills) that sessions run on, and its version history is append-only. Each version is immutable once created, so a past one can't be edited.

The way forward is a new entry. The developer sends the corrected system prompt with `POST /v1/agents/{id}`, and because the update changes the agent, it becomes the next version number. If the typo is in version 2 and the latest is 4, the correction becomes version 5. Version 2 keeps its typo, and any session pinned to it gets that same configuration.